Maya runs a marketplace for secondhand furniture. Listings and buyer comments have grown far beyond what her two reviewers can read, and she wants Claude to screen every post. Her prototype uses the largest model she could pick, and she worries about the bill once all traffic flows through it.

Data volume belongs at the center of this model decision. Content moderation touches every post, so the size of the data drives the cost. When cost is a concern, a smaller model such as Claude Haiku 5.5 is an excellent choice because it is cost-effective.

Maya should count her monthly posts and their typical length, then compare models at that volume. Anthropic's own estimate shows how wide the gap can be: moderating 1 billion posts a month comes to $3,610 USD with Claude Haiku 5.5 and $180,500 USD with Claude Opus 5. Actual costs might differ from those estimates.